While debugging Claude API calls from Python, you may want the Anthropic SDK's OpenTelemetry spans to record content. That request is made on the client, in its `open_telemetry` dict: add a `traces` key whose value is `{"content_mode": "content"}`. The same dict can name the tracer provider that the client should use, so one constructor call covers both choices. Here `provider` stands for an OpenTelemetry `TracerProvider` that your program has already built.

```python
client = Anthropic(
    open_telemetry={
        "tracer_provider": provider,
        "traces": {"content_mode": "content"},
    }
)
```